A homemade script at a property-management company rewrites every AWS policy into a house format, keeping principals and actions and discarding everything else. The developer of the company's maintenance-request sorter is about to run the policy for Claude's encryption key through it.

That would break customer-managed encryption keys (CMEK), where Claude uses a key held in the customer's AWS KMS. Verification of the key fails if the policy loses the `kms:EncryptionContext:anthropic:org_uuid` condition. The statement granting Anthropic `kms:Encrypt` and `kms:Decrypt` has to keep this block:

```json
"Condition": {
  "StringEquals": {
    "kms:EncryptionContext:anthropic:org_uuid": ["<ORGANIZATION_UUID>"]
  }
}
```

The operator is `StringEquals`, and the value is an array that holds the Anthropic organization ID. That ID is the UUID alone, written without the `org_` prefix. The developer should skip the script for this policy, or change it so the condition survives.